**Two useful sentences on each trail page**

Hikers ask a trip-planning app whether a route is open this weekend. The agent behind it, built on the Claude API, fetches park web pages where the closure notice is a couple of sentences surrounded by navigation links, donation appeals and footers. All of that surrounding text lands in the context and is billed as input.

The web fetch tool in Claude Platform offers dynamic filtering for this case. It keeps boilerplate from fetched pages out of the context, which lowers the input tokens that each page contributes.

The developer should judge the change on cost per completed task and check it against the app's eval, confirming that closure notices still reach the answer. Because the change edits the request's `tools`, it is best applied to new conversations; a conversation already in flight pays for a restarted prompt cache.